Minor versions of the Anthropic Go SDK, the Go library for the Claude API, carry no guarantee of full backward compatibility. The package generally follows SemVer (semantic versioning) conventions, with two kinds of backward-incompatible change that may still ship in a minor release. One kind touches library internals that are technically public but not intended or documented for external use. The other kind isn't expected to impact the vast majority of users in practice.